`GetFile`, `ListFiles`, `DeleteFile`, `GetBatchInference`, `ListBatchInferences`, `CancelBatchInference` and `DeleteBatchInference` are the seven extra actions that complete the Zero Data Retention (ZDR) lockdown on Claude Platform on AWS. Each carries the `aws-external-anthropic:` prefix in an IAM policy. They join `CreateBatchInference` and `CreateFile`, which the basic Deny already lists. Add them when the workspace must never hold files or batches. The extended policy is still Deny-only, so an Allow policy remains necessary.